**Q: I'm new to Claude Tag. If I choose Opus for our channel, do I have to go back and change it by hand each time a newer Opus comes out?**

Not if you pick a model family instead of one specific model. The Claude Code 2.1.284 release (September 28, 2026) added model family choices to Claude Tag, such as "Opus (latest)". A family choice follows the newest model in that family, so the selection moves forward without you editing it. The option was added in three places: a thread, a channel default, and your own DM with Claude. For your case, set the channel default in Claude Tag to "Opus (latest)" and it will track the newest Opus model.